An automated test at a parking-app company fails on its first run. It saves an assistant setup, compares the reply with what was sent, and finds that the reply contains more.

That is expected in Claude Managed Agents (beta). Creating an agent, a reusable and versioned configuration, returns an echo of the submitted fields plus two kinds of additions. First, omitted `model` fields are filled with defaults. In one example response, a request with `model="claude-opus-5-6"` produced:

```json
{
  "id": "claude-opus-5-6",
  "effort": { "type": "medium" },
  "speed": "standard"
}
```

Second, the response adds the agent's `id` (for example `agent_01HqR2k7vXbZ9mNpL3wYcT8f`), its `type` (`"agent"`), its `version`, and the timestamps `created_at`, `updated_at` and `archived_at`. The test should compare only the fields it supplied and allow for a model string coming back as an object.